**Q: I turned on the sandbox in my Python Agent SDK app and added network settings, but Claude still fetches web pages with WebFetch. Is the sandbox broken?**

It's working as designed. In the Python Agent SDK (`claude-agent-sdk`), network settings go in `SandboxNetworkConfig`, the dictionary you pass under the `network` key of `SandboxSettings`. Those settings apply to sandboxed Bash commands, and only when `enabled` is `True` in the parent `SandboxSettings`. They do not restrict the WebFetch tool. WebFetch is governed by permission rules instead, so that is where to control which sites it can reach.

```python
from claude_agent_sdk import ClaudeAgentOptions

options = ClaudeAgentOptions(
    sandbox={
        "enabled": True,  # required for the network settings to apply
        "network": {"deniedDomains": ["example.com"]},
    }
)
```

Here the deny entry covers sandboxed Bash processes, not WebFetch calls.